**New model string, same throughput?**

*Need the ID that replaces `claude-opus-5` for Claude Fable 5.2. Also, my tier stays the same, so my token limits do too, right?*

Here is the ID change in Python:

```python
model = "claude-opus-5"  # Before
model = "claude-fable-5-2"  # After
```

Your limits don't carry over. Claude Fable 5.2 has its own rate limit, separate from the one for Claude Opus 5, and its token limits are lower at each tier. Traffic that fits comfortably within your Claude Opus 5 allowance may not fit within Claude Fable 5.2's, so look up your rate limits for Claude Fable 5.2 and compare them with your load before you send production traffic to it.